Does a blank first delta mean that a streamed thinking block has no text? Not necessarily, since a block with text can begin with empty deltas on the Claude Messages API. Blank content is also what to expect when a block holds reasoning that the display setting leaves out: one or more `thinking_delta` events whose `thinking` string is empty, then the signature. That behavior applies to the thinking display values `"omitted"` and `"updates"` (beta).